Where a review runs determines whether a Claude Enterprise organization's AI security server sees it through Inference hooks. Started by a user locally in Claude Code with `/code-review`, the review is governed and subject to the server's verdict. Run by Anthropic on a GitHub pull request, it isn't governed and its model calls don't go to the endpoint. The ungoverned case is Code Review, a research preview.